**A long research session that keeps searching the web**

A technical writer spends a whole day in one interactive Claude Code session comparing libraries. On an older version, web searching stopped partway through the day, and he wants to know whether that still happens.

That stop came from the WebSearch budget, the allowance of web search calls, which used to end after 200 calls. Claude Code 2.1.290 changed the interactive session's budget so that it refills over time, at 100 calls per hour.

The environment variable `CLAUDE_CODE_WEB_SEARCH_REFILLS_PER_HOUR` sets the refill rate, and a value of 0 turns it off. To switch it off from his shell, he would start Claude Code like this:

```bash
CLAUDE_CODE_WEB_SEARCH_REFILLS_PER_HOUR=0 claude
```

If he leaves the variable unset, he gets the rate of 100 calls per hour.